Two tickets land on the same morning for Dmitri, who supports staff at a manufacturing company. One reports trouble with the service that answers model requests, and the other asks how to roll the desktop app out to a second plant. Under Claude Enterprise, Anthropic hosted the models, so he is used to one destination for both.

The company has since moved to Claude Desktop on 3P, where the app routes all inference through a provider such as Amazon Bedrock, Google Cloud's Agent Platform (formerly Vertex AI), or Microsoft Foundry. Support now splits in two. Questions about the inference service go to the cloud provider, so the first ticket goes there. Questions about the desktop app and the rollout go to Anthropic, which covers the second.